# Publishing skills and plugins to a Claude organization's library

Members of a Claude Team or Enterprise organization can submit a skill or plugin they have built to the organization's library, where everyone can use it. How submissions are handled depends on the **Publishing** setting, found on the "Policy" tab of **Organization settings > Plugins & skills**. It has three values.

**Requires review** places an owner between the author and the library. Nothing is published until an owner approves it, and each later version of the item passes through that same review. At submission time the author proposes how the item is offered. The owner may keep that proposal or change it when approving.

**Open** removes the approval step. Submitted skills and plugins go into the library without review, and anyone in the organization can install them. Authors have no way to choose a different offering. Two qualifications apply on Enterprise plans. When Skill and plugin security scanning is on, a new item is not listed for other people until it passes the scan, which usually takes a few minutes. Users whose custom role doesn't allow publishing to the whole organization continue to go through review.

**Off** closes the submission path for users, who no longer see the "Publish to org" button. It does not restrict owners, who can keep adding skills and plugins to the organization directly.